# The grammar pipeline and its consequences for data handling

When a Claude API request carries a JSON schema, the API compiles that schema into a grammar. JSON outputs (`output_config.format`, which shapes Claude's response) use this pipeline, and so does strict tool use (`strict: true` on tools, which validates tool names and inputs). Several data handling rules follow from this one mechanism.

The first concerns zero data retention (ZDR). Structured outputs on `/v1/messages` are eligible in a qualified sense, with restrictions applying to Covered Models. Prompts and responses are not kept beyond the API response, unless a model's own data retention requirements apply or retention is needed to comply with law or combat misuse. The schema is the one item cached: it is held for optimization for as long as 24 hours after it was last used. Since strict tool use shares the pipeline, it carries identical terms, including the Covered Models restrictions and the 24-hour schema cache.

The second concerns HIPAA. Structured outputs are eligible for HIPAA readiness, provided protected health information (PHI) never enters the schema. Compiled schemas are cached separately from message content and don't get the same PHI protections. Property names, `enum` values, `const` values and `pattern` regular expressions must all be free of PHI, which belongs only in prompts and responses, where HIPAA safeguards apply.

As for reach, every Claude model supports the feature through the Messages API. The platforms are the Claude API, Amazon Bedrock, Amazon Bedrock (bedrock-runtime), Claude Platform on AWS, Microsoft Foundry, and Claude Models on Google Cloud in its Anthropic managed and Google managed versions. Managed Agents is the exception: structured outputs aren't available there.